**Why is there no `prompt_id` when my Claude Code status line first renders? I figured it was always there.**

It isn't there from the start. `prompt_id` is a UUID that identifies the user prompt currently being processed, and Claude Code adds it to the status line JSON only after the first user input. Before then the key is omitted from the object your command reads on stdin.

Once it appears, the value looks like `"550e8400-e29b-41d4-a716-446655440000"` and matches the `prompt.id` attribute on OpenTelemetry events. A script that displays it should allow for the gap at the start of a session:

```bash
jq -r '.prompt_id // empty'
```